**Why an `idle` session refused to be archived**

A cleanup job sees an `idle` session in Claude Managed Agents (beta), tries to archive or delete it, and gets a 400. Status alone doesn't clear the request: a workflow run (a background, multi-agent program execution) may still be open, for instance paused. The same request might succeed another time. Waiting out a paused run lasts until its lifetime passes, so the alternative is asking the agent to stop its runs. Retry when every run has ended and the session is `idle`. The error's `error.details.error_code` can be `"workflow_run_open"`.